**A `400` error on a worker's tool result**

When a self-hosted Claude Managed Agents server answers a worker's tool result with a `400` error, look at how any image or document in that result is supplied. Returning these by web address is something workers can't do on a self-hosted server. One cause of the rejection is therefore a `url` source in the result, and worker code that produces such results needs review before an application moves over.